An event-driven design looked tidy to a developer at an advertising agency: watch the stream of organization events, and update the client-billing table whenever someone relabels a desktop session. Weeks later, the handler has never fired.

The Compliance API's Activity Feed doesn't record tag changes on local sessions, the Claude Code and Cowork sessions on users' machines. A Claude Enterprise organization keeps tags current by polling the local session list endpoint, `/v1/compliance/apps/sessions/local`, with the `updated_at.gte` filter in overlapping windows.

Each run sets `updated_at.gte` a few minutes before the previous run's start time. A bound at exactly the previous time can silently and permanently drop a session whose final call was still indexing. Because windows overlap, the job deduplicates sessions on `id` and stores each returned `tags` object. A new tag shows up only after the session's next Claude API call.